**I've got a client update drafted by `/legal-clinic:status client` and it reads fine. What has to happen before I send it?**

Anthropic's legal-clinic `status` skill (anthropics/claude-for-legal) treats sending a client status update as a consequential action. The gate is the supervision workflow in the `## Supervision style` section of `~/.claude/plugins/config/claude-for-legal/legal-clinic/CLAUDE.md`, the plugin's config file. It is reinforced by the Part 0 role check, which confirms that a licensed supervising attorney owns the setup. Confirm two things before sending. First, the draft must have been reviewed under the clinic's supervision protocol, whether that is queue, flag or lighter-touch. Second, every internal review label, such as `[AI-ASSISTED DRAFT]` and `[VERIFY]`, must be removed from the client's copy.